The ZDR (zero data retention) status of Claude Managed Agents, a beta product, is "not eligible". One case is carved out: self-hosted Managed Agents under Legacy ZDR. The retention behavior to plan around concerns sessions, which are the runs that you start from an agent. Each session is a stateful resource, and its transcript persists until you delete it.